**Q: Release checklist time. The app calls Claude through Apple's Foundation Models framework with the API key I've been developing with. Good to ship as is?**

Not with that setup. Shipping an app that uses Claude for Foundation Models (Swift, beta) calls for one of two arrangements: App Attest, or a proxy running on your own back end. In the `auth:` parameter of `ClaudeLanguageModel`, `.appAttest` lets you ship without a back end and `.proxied` routes requests through yours, while `.apiKey` is meant for iterating during development. One more checklist item applies if you go with App Attest: review Anthropic's guidance on models and data retention before you settle on a model.